Outbound traffic from a restricted Claude Managed Agents (beta) cloud sandbox can be opened in three ways: by naming individual hosts, by admitting the agent's configured MCP server endpoints, or by admitting public package registries and code hosts. The last two are switches that stay off until a developer turns them on. With `"type": "limited"` in `networking`, the matching fields are `allowed_hosts`, `allow_mcp_servers` and `allow_package_managers`. In the Python SDK example below, only the host list is given, so both switches keep their default of `false`:

```python
environment = client.beta.environments.create(
    name="status-checker",
    config={
        "type": "cloud",
        "networking": {
            "type": "limited",
            "allowed_hosts": ["status.example.com"],
        },
    },
)
```